Sofia's release-notes skill in Claude Code reads the changelog correctly at the start of a session. Later, after Claude has been working inside a subfolder, the same skill can't find the file. Her `SKILL.md` has this line:

```markdown
Changelog: !`cat CHANGELOG.md`
```

That line is an injected command, which runs before the skill content goes to Claude and is replaced by its output. Claude Code runs such commands in the session shell's current working directory, and that directory changes whenever Claude runs `cd`. A relative path therefore points to different places at different moments, and a failed command aborts the whole invocation.

Paths that must resolve identically every time should be built on `${CLAUDE_SKILL_DIR}` or `${CLAUDE_PROJECT_DIR}`. For her changelog, Sofia writes:

```markdown
Changelog: !`cat ${CLAUDE_PROJECT_DIR}/CHANGELOG.md`
```